The proxy, one of the two containers in an MCP tunnel's stack (Claude Platform, research preview), is the component that terminates inner TLS. It does so with a certificate signed by a certificate authority (CA) under the developer's control. In the quickstart, its config names the server certificate and key:

```yaml
tls:
  cert_file: /data/tls.crt
  key_file: /data/tls.key
```

The Claude Console receives a different file, the CA certificate `data/ca.crt`.